Three kinds of Bundle are off limits, wholly or mostly, to changes through the Claude Tag API (beta, Claude Enterprise organizations only). The on-call Bundle, which claude.ai attaches during an on-call setup, returns `400` `bundle_on_call` when its contents are changed. A Bundle with an unsupported attachment, such as one to a project, returns `400` `bundle_attachment_not_supported` for content changes other than deleting its credentials. A Bundle that Claude Tag manages for itself returns `404` to any request.